At the end of a period, a controller must confirm that token quantities add up, that the books agree with the blockchain, and that holdings are valued at current prices.

The TRES Finance plugin for Claude Code includes the tres-report-advisor skill, which lists three reconciliation and period-end reports. Asset Roll Forward (`ASSET_ROLL_FORWARD`) is an asset quantity roll forward with a safety check. Ledger Reconciliation (`RECONCILIATION_LEDGER`) is the full on-chain versus book reconciliation, done in 5 layers. Revaluation (`REEVALUATION`) covers unrealized gains, mark-to-market and impairment.

Each of the controller's three checks maps to one report in that order. Anyone generating them programmatically should copy the API types exactly, since the Revaluation report's type is spelled `REEVALUATION` and Ledger Reconciliation's type puts the words in reverse order.